If a Claude Managed Agents session pauses on a built-in or MCP tool call and your TypeScript loop never responds, check which event types the loop handles. A loop that covers only custom tool calls and the idle status has no path that answers such a pause. The fix is one more branch: when `event.evaluated_permission === "ask"`, send a `user.tool_confirmation` through `client.beta.sessions.events.send` with `tool_use_id: event.id` and a `result` of `"allow"` or `"deny"`. Answer `"deny"` on unattended runs, and never allow every paused call. The branch belongs on `agent.tool_use` and `agent.mcp_tool_use`.